Reading through his nonprofit's Claude Enterprise activity records, Samuel spots an organization data export that none of his fellow administrators remembers requesting. Before asking around again, he wants to see whether Anthropic began it.

The answer is in the audit log rows themselves. Both `org_data_export_started` and `org_data_export_completed` carry two fields in `event_info`:

- `export_type`: all organization data.
- `initiated_by_anthropic`: a yes/no value telling whether Anthropic started the export.

A yes in `initiated_by_anthropic` means Anthropic started it; a no means it did not, and Samuel can check `actor_info` for details on the actor, if available.

Audit logs are for Enterprise organizations only. Owners and Primary Owners export them under Organization settings > Data and Privacy, except where customer-managed encryption keys are in use, in which case the events come through the Compliance API.